**Decision guide: can your Claude app use async tools?**

Anthropic announced async tools for the Claude API so that Claude doesn't have to stop for every tool it calls. An app tells Claude that a tool is still running, sends the result later, and Claude can keep working in the meantime. Four questions determine whether the feature is open to a given project.

**Which model do you use?** Async tools work with Claude Opus 4.8 and newer models.

**Which product do you build on?** The release stage differs between the two products that offer the feature:

| Product | Status of async tools |
|---|---|
| Messages API | Generally available |
| Claude Managed Agents | Public beta |

**Are you sending batch requests?** If so, async tools are ruled out, because they aren't available in batch requests.

**Does your organization or platform have access?** Availability is not universal. Async tools aren't available to some organizations and platforms.

A project on the Messages API that passes these checks has a setup step to complete: adding the `wait_20261101` tool to `tools`. Claude may have nothing else to do while a tool result is still outstanding, and `wait_20261101` is included so that Claude can wait at that point.